**I'm confused: my pod already has `serviceAccountName`, so I put that name in `ANTHROPIC_SERVICE_ACCOUNT_ID` too. Correct?**

That variable needs a different value. Claude API Workload Identity Federation involves two identities: the Kubernetes service account, which appears in the token as `system:serviceaccount:<namespace>:<service-account>`, and an Anthropic service account, whose ID starts with `svac_`. The federation rule connects them by matching the first and targeting the second:

```json
"match": {
  "subject_prefix": "system:serviceaccount:inference:inference-worker",
  "audience": "https://api.anthropic.com"
},
"target": {
  "type": "service_account",
  "service_account_id": "svac_..."
}
```

Leave `serviceAccountName` as the Kubernetes name. Set `ANTHROPIC_SERVICE_ACCOUNT_ID` to the `svac_...` ID, and set `ANTHROPIC_FEDERATION_RULE_ID` to the `fdrl_...` ID of the rule that holds this mapping.